The day before the monthly meeting of the Model Context Protocol (MCP) Governance Working Group, an occasional attendee notices that no topics have been posted in `#governance-wg`. At his own company an empty agenda means no meeting, so he nearly deletes the calendar entry.

He should keep it. The group's monthly working session is a standing slot, and its charter says that it is not cancelled for lack of an agenda.

The charter does cover the case where interest truly dries up. If three consecutive sessions draw neither attendance nor agenda items, the Leads propose a reduced cadence or retirement to the Core Maintainers. Both must be missing, three times in a row: a session with attendees and no agenda does not count toward that trigger.